**Working in the Zoom plugin for Claude and I need live audio and video from meetings. I assume the WebSockets skill isn't the one and there's a separate skill for that?**

That assumption holds. The plugin's `setup-zoom-websockets` skill, a reference for persistent Zoom event streams, says to use the `rtms` skill instead when you need real-time audio, video or transcript data. RTMS is short for Realtime Media Streams, Zoom's media streams, which suit AI/ML and live transcription work. The WebSockets skill covers event notifications, such as meeting events and user events, for apps that react to what happens in Zoom. For live audio and video from meetings, `rtms` is the skill in the same Zoom plugin to turn to.